Finding where a memory store appears inside a session means checking `mount_path`, which the session's memory store resource provides as the exact path. The directory sits under `/mnt/memory/` and is derived in two steps: letters are lowercased, and each run of characters that are not ASCII letters or digits collapses to a single hyphen. The input to that conversion is the store's `name`, set in the Anthropic Terraform provider on the `anthropic_beta_memory_store` resource.